The webinar "Building the future of AI coding with MCP in VS Code and Claude" includes a live demo of GitHub Copilot's agent mode powered by Claude, shown with MCP integrations. The demonstration is one of four items in the webinar's list of what viewers will learn. The other three are the MCP ecosystem, building and using MCP servers effectively, and advanced MCP features beyond tools. The webinar is available on demand on claude.com.